**We're a nonprofit. Visitors to our site get Claude-written recipe suggestions at no charge, with no chat box anywhere. We have no "customers," so I assume we answer Internal use when linking our Google Cloud project?**

That one is **Customer use**. When Anthropic's Verification Portal asks what a cloud account is used for, the test is who uses the product or service. If people outside your business use it, it's **Customer use**, and neither a zero price nor the lack of a way to prompt the model changes that.

**Internal use** means assistants, coding help, or data analysis for you or your team. If your staff also use Claude that way, keep the internal and customer workloads in separate accounts. Changing the answer later requires Anthropic support.